Colons separate the parts of a command group in the `ant` CLI, where the Anthropic Python SDK uses dots. For Workload Identity Federation administration on Claude Platform, Python's `client.organization.federation.issuers` (OIDC provider registrations) corresponds to `ant organization:federation:issuers`, and `client.organization.federation.rules` corresponds to `ant organization:federation:rules`. Service accounts change in one more way: the underscore in `client.organization.service_accounts` is a hyphen in `ant organization:service-accounts`. These Admin API endpoints take an `org:admin` OAuth token, not an Admin API key.